Claude Code sessions count toward active users in the Claude Enterprise Analytics API under two conditions. The session, local or remote, must be associated with the Claude Enterprise organization, and it must have included tool use or git activity. One such session makes the user active for that day. Two other routes work independently of Claude Code: sending at least one chat message in Claude, or having at least one Cowork session with tool use or message activity.